Having answered every question about accounts and strategy, a CFO at a staking company wants to see the proposed mappings in a form he can read line by line and mark up.

Step 5 of the `tres-erp-rule-suggestions` skill in the TRES Finance plugin for Claude Code provides that. Only after the architecture is agreed does Claude propose the ERP rule set, as a table with columns for number, rule name, conditions and accounts:

| # | Rule Name | Conditions | Accounts |
|---|---|---|---|
| 1 | ETH Inventory | asset_class=Ether | inventory_account=... |

In Step 6, Claude presents the final rule table and iterates with the user until it is approved. The CFO can ask for changes as often as needed, and the rules are created on the Tres Finance platform only in Step 7, after his approval.